**Which exit code makes my Claude Code hook script stop a command?**

New to hooks. My script checks Bash commands before they run and prints no JSON. Does exiting 0 mean "approved"?

**Answer:** Use exit code 2 to stop it. For a `PreToolUse` command hook (a shell command that Claude Code runs before a tool call executes) that signals only through its exit code, the two values mean:

- **0:** the hook reports no decision, which is different from an approval.
- **2:** the tool call is denied. Claude Code blocks the command and shows Claude whatever the hook wrote to stderr.

Since Claude reads that stderr text, put the reason there:

```bash
echo "Blocked: dropping tables is not allowed" >&2
exit 2
```